**`renderExistingParticipants()`**

`renderExistingParticipants()` is the function in the Zoom plugin's Session Join Pattern that handles a mid-session join with the web Zoom Video SDK. It first waits 500 ms so that all participants are loaded. It then loops over `client.getAllUser()` and attaches video for each user whose `bVideoOn` is true, skipping the current user.

```javascript
await new Promise(resolve => setTimeout(resolve, 500));

const users = client.getAllUser();
const currentUserId = client.getCurrentUserInfo().userId;

for (const user of users) {
  if (user.bVideoOn && user.userId !== currentUserId) {
    const element = await stream.attachVideo(user.userId, VideoQuality.Video_360P);
    document.getElementById(`video-${user.userId}`)?.appendChild(element);
  }
}
```